**Multiple blocks per message in tool-enabled Claude conversations**

Multiple blocks per message describes the shape of Claude's responses once tools are involved. One response from Claude on Google Cloud's Vertex AI can hold text blocks, which contain written output, and tool use blocks, which ask the application to run a function. Helper functions that add messages to the history or return Claude's reply are affected when they were written for plain text only. They need to be updated to handle blocks before the conversation loop for repeated tool calls is implemented.